An audiobook publisher's tagging tool has a "halt everything" switch. A producer flips it, the ordinary helpers stop, and yet the large chapter-tagging job carries on. The developer tries aiming the stop at one of that job's workers, with no result.

The tool runs a Claude Managed Agents (beta) session with dynamic workflows, and the tagging job is a workflow run, which creates session threads of its own. The switch sends `user.interrupt`, and in such a session that event ends no run. Putting a run thread's ID in `session_thread_id` stops nothing either.

Pending tool calls are treated differently by thread. The interrupt closes those of other child threads, but the client should not depend on it to close those of a run's thread. Run threads can be recognized by `workflow_run_id`, which is `null` on every other thread, so the interface can avoid promising a stop for them.